**Q: What's the smallest set of `match` cases I can get away with for an async-tools loop in Python?**

Four, for a basic client in Claude Managed Agents (beta, header `managed-agents-2026-04-01`). `agent.custom_tool_use` starts the tool, `agent.message` prints the `text` blocks in `event.content`, `session.status_idle` checks `event.stop_reason.type`, and `session.status_terminated` breaks. Here `deploy` is your function that runs the tool and sends its result:

```python
for event in stream:
    match event.type:
        case "agent.custom_tool_use" if event.name == "deploy":
            threading.Thread(target=deploy, args=(event.id, event.input)).start()
        case "agent.message":
            for block in event.content:
                if block.type == "text":
                    print(block.text)
        case "session.status_idle":
            if event.stop_reason.type != "requires_action":
                break
        case "session.status_terminated":
            break
```

The loop skips permission checks, so it suits only tools on `always_allow`. It also assumes one `deploy` call, no budget, and no other call waiting on you.